**Q: Hi! I'm a study manager, not an admin, and I'd love to hook my own Claude account up to Medidata. Where do I click?**

As an individual Claude user, you connect the Medidata connector from your own settings:

1. Go to **Settings > Connectors**.
2. Find **Medidata**.
3. Click **Connect**.
4. Follow the authentication instructions.

The Admin settings area is a separate path: on the Team and Enterprise plans, an Organization Owner uses Admin settings > Connectors to add Medidata to the team. What you can do after connecting depends on your Medidata access. Platform Help is open to all Medidata platform users, and Site Ranking is limited to subscribed customers of Medidata's Intelligent Trials/Study Feasibility application.